Restricting the tools available to a Claude Code slash command takes one line in the command file's YAML frontmatter. A value such as `Read, Bash(git:*)` lists the tools, and the plugin-dev command-development skill uses a shorter list in its Git status example:

```markdown
---
description: Show Git status
allowed-tools: Bash(git:*)
---
```

The field that carries this restriction on tool access is named `allowed-tools`.